**The address is missing its path**

Lena maintains an inventory of outside services her organization sends data to. Her comparison script flags a mismatch: a colleague registered a collector URL with a path, but the history entry shows only `https://collector.example.com`.

Nothing is wrong. Lena is reading Anthropic's Compliance API activity feed (`GET /v1/compliance/activities`), where `platform_telemetry_destination_created` records that a telemetry destination, an endpoint that receives telemetry, was registered for the organization. Its optional `endpoint_url` holds the scheme, host and port of the endpoint URL, with no path:

```json
{
  "type": "platform_telemetry_destination_created",
  "telemetry_destination_id": "tdst_01HX...",
  "endpoint_url": "https://collector.example.com"
}
```

One exception affects her script: older events can carry the whole URL as stored. Lena therefore reduces both sides to scheme, host and port before comparing, which works for old and new events alike.